Developers who run Claude on Microsoft Foundry, Claude Platform on AWS, Amazon Bedrock or its bedrock-runtime variant, either the Google managed or the Anthropic managed form of Claude Models on Google Cloud, or the Claude API have a stable way to classify declined requests. The supported models, by family:

- Haiku: `claude-haiku-5-5`
- Sonnet: `claude-sonnet-5-6`, `claude-sonnet-5-5`
- Opus: `claude-opus-5-6`, `claude-opus-5-5`, `claude-opus-5`
- Mythos: `claude-mythos-5-2`, `claude-mythos-5-1`, `claude-mythos-5`
- Fable: `claude-fable-5-2`, `claude-fable-5-1`, `claude-fable-5`

The feature is called refusal categories.